**Planning on an Opus model, then continuing on Claude Sonnet 5.6**

A pipeline can start a conversation on an Opus model and pass it to a Sonnet model, and the versions decide whether the reasoning comes along. Starting on Claude Opus 5 or Claude Opus 5.5 and continuing on Claude Sonnet 5.6 preserves it, as does starting on Claude Sonnet 5.5. Starting on Claude Opus 5.6 does not. Continuing on Claude Sonnet 5.5 fails to preserve reasoning from Claude Opus 5 or Claude Opus 5.5, because that model can't read their output. What carries over in the working cases is the earlier model's thinking blocks.